Roster naming in Claude Managed Agents multiagent sessions (beta) follows two rules: every agent `name` must be unique across the roster, the list of agents a coordinator can delegate to, and no agent should be named `self`. The `{"type": "self"}` entry stands for the coordinator and is shown to it under the coordinator's own name. With this Python SDK roster on a coordinator named "Research lead", the second entry appears as "Research lead":

```python
"predefined_agents": [researcher.id, {"type": "self"}]
```

Here `researcher` is an agent created earlier with a different name.